**Writing the post-processing step for batch results that used server tools**

My handler treats every Claude batch result as a finished answer. Is there a case I'm missing?

Yes: check for `stop_reason: "pause_turn"`. Server tools such as web search run in an agentic loop on Anthropic's side, and that loop has a per-turn iteration limit, higher in batches than in synchronous requests. When the loop reaches it, the result comes back with that stop reason and the turn is unfinished. Continue it by submitting a follow-up request that contains the returned content.

Add a second branch if your requests enable Resumable Messages, a beta feature. Those paused results are continued in a later batch, and you send the result's resumption token together with the paused content.